The inference provider of your self-hosted Claude Managed Agents server is the service through which risk detection reaches its model. Risk detection is the feature that reviews agent sessions in checks. For each review, it calls Claude Haiku 5.5 through that provider, and the provider bills you for the calls. The provider thus has two roles for risk detection: it is the path for the model call and the party that charges for it.